**Sorting a failed channel removal by status code**

When an attempt to remove a Slack channel through the beta Claude Tag API (Claude Enterprise organizations only) fails, the status code decides where to look next. Failures other than `400` belong to Claude Tag API troubleshooting. A `400` means it's time to compare the channel against the channel removal rules, found within the Claude Tag channel and workspace rules.